The Financial Advisors plugin's listing on the Claude marketplace illustrates its two meeting uses with example prompts that contain sample client names. Pre-Meeting Prep is shown with "Prep me for my 2pm review with the Nguyen family", a request to get the advisor ready for a scheduled client review. Post-Meeting Follow-Up is shown with "Draft the recap email and CRM notes from today's meeting with Sarah Chen", where CRM means the advisor's customer relationship management system.